A QA tester has been asked to sign off on a new Zoom event listener before lunch. He did not write it and needs a few pass-or-fail tests that show whether the basics work.

The WebSockets runbook in the Zoom plugin for Claude lists three quick probes:

- The access token request succeeds and returns JSON.
- The WebSocket connects and receives at least one subscribed event.
- The reconnect path works after a forced disconnect.

The second probe has two halves, so an open connection alone does not pass it; an event covered by the subscription has to arrive. The runbook notes that a connection with no events can result from no triggering activity, so the tester should cause something the subscription covers. For the third probe he breaks the connection deliberately and watches whether the service comes back.